**Q: I keep seeing memory, compaction and tool-result clearing mentioned together for Claude agents. Aren't they three ways of doing the same thing? Which one should I pick?**

They target different problems, and all three have first-party support in the Claude API. The memory tool (`memory_20250818`) solves the cross-session problem: the agent writes notes to a persistent `/memories` directory that a later session can read. The other two solve the in-session problem. Tool-result clearing drops old, re-fetchable tool results while keeping the record that the call happened, and compaction distills the context window into a summary.

Pick by symptom. If tomorrow's session has to rediscover what today's learned, use memory. If a single session's context keeps growing, use clearing or compaction.